**My plan is to run the `ant` CLI login on our build runner so the pipeline can call the Claude API, same as on my workstation. Sound right?**

Keep that login for your workstation. Signing in with `ant`, the command-line tool for the Claude API, is the recommended method for local development. A build pipeline is a different case: when code runs in CI, or on a server that has an identity provider, set up Workload Identity Federation instead.

So where the code runs decides the method. On your own machine, `ant auth login` opens a browser and signs you in. If you'd prefer not to sign in through the CLI, the Claude Platform quickstart offers an API key as the alternative, supplied through the `ANTHROPIC_API_KEY` environment variable.